A smart home controller rewrites the list of functions Claude can call whenever a lamp or thermostat comes online, inserting the current device names into each description. Long conversations keep getting billed as though they were brand new.

Claude prompt caching builds its stored prefix in a fixed hierarchy: `tools` → `system` → `messages`. A change at one level invalidates that level and every level after it. Editing an earlier message affects only the messages cache, and editing the system prompt affects system and messages. Tool definitions come first, so modifying their names, descriptions or parameters invalidates the entire cache.

The controller should keep the `tools` array as first sent. On supported models (Claude Sonnet 5 is not one), it can report device changes by appending a mid-conversation system message, `{"role": "system"}`, with the update as text, so that the cached prefix still matches.